# Decision guide: choosing a JWKS source mode for a federation issuer

Registering an issuer for Workload Identity Federation (the Claude Platform feature that exchanges your identity provider's JWT for an Anthropic token) includes telling Anthropic where to get the public keys that verify JWT signatures. The key set is called the JWKS, and the issuer's `jwks` field configures it. Its `type` is `discovery`, `explicit_url` or `inline`. Each type has its own companion fields, which cannot be mixed.

**Does your identity provider serve a standard OIDC discovery document on the public internet?** Keep the default, `discovery`. Most managed providers support it, including EKS, GKE, Cloud Run, GitHub Actions and Entra ID. Anthropic requests `<discovery_base or issuer_url>/.well-known/openid-configuration`, reads `jwks_uri`, and downloads the keys from that address. Add the optional `discovery_base` when the discovery URL differs from `issuer_url`.

```json
{ "type": "discovery", "discovery_base": "https://..." }
```

**Is discovery missing or internal-only, while the JWKS is public?** Choose `explicit_url`. Anthropic loads the keys straight from `url` and never connects to `issuer_url`, which serves only as a string to compare with the `iss` claim.

```json
{ "type": "explicit_url", "url": "https://..." }
```

**Is the environment air-gapped, is it a self-managed Kubernetes cluster with a cluster-internal issuer URL, or do you want explicit control over key rotation?** Choose `inline`. You provide the JWK objects, meaning the `keys` array of the JWKS document without its wrapper object. Anthropic sends no outbound request, and `issuer_url` is again used just for the `iss` comparison.

```json
{ "type": "inline", "keys": [...] }
```

**Does the issuer serve TLS from a private CA?** Both `discovery` and `explicit_url` take an optional `ca_cert_pem` string for that case.